**Connector first, mouse and keyboard second**

A task involving Slack or Google Calendar can go through a connector to that service, and Claude starts there because it looks for the most precise tool available. If there is no connector, Claude can instead operate the browser, mouse, keyboard and screen directly, scrolling, clicking and exploring, after getting the user's explicit permission, which Anthropic says it always requests. This ordering describes computer use as enabled in Claude Cowork and Claude Code.